An incident-response tool has finished an OAuth sign-in with Slack and now holds an access token, an expiry time and refresh details. Its developer wants an agent to use them against Slack's MCP server. In Claude Managed Agents (beta), such logins are stored as credentials in a vault, which sessions attach.

The Anthropic Java SDK describes this kind of credential with `BetaManagedAgentsMcpOAuthCreateParams`, passed to `.auth(...)` on `CredentialCreateParams`. Its builder takes `mcpServerUrl`, `accessToken`, `expiresAt` and `refresh`:

```java
var credential = client.beta().vaults().credentials().create(vault.id(),
    CredentialCreateParams.builder()
        .displayName("Alice's Slack")
        .auth(BetaManagedAgentsMcpOAuthCreateParams.builder()
            .mcpServerUrl("https://mcp.slack.com/mcp")
            .accessToken("xoxp-...")
            .expiresAt(OffsetDateTime.parse("2026-04-15T00:00:00Z"))
            .refresh(refresh)
            .build())
        .build());
```

`mcpServerUrl` names the server the token is for, and `refresh` is a built `BetaManagedAgentsMcpOAuthRefreshParams` holding the token endpoint, client ID, scope, refresh token and client secret.